Mirela builds software for a veterinary clinic and has sketched nine small functions for her agent: create appointment, move appointment, cancel appointment and so on. Each has a one-line description and returns a whole database row. She wonders whether this is a sensible design.

The `cma-primitives.md` inventory in Anthropic's launch-your-agent repository lists four best practices for custom tools in Claude Managed Agents, meaning tools that the client executes itself:

- Write very detailed descriptions.
- Consolidate related operations under one tool with an `action` parameter.
- Namespace tool names.
- Return only high-signal output.

Applied to Mirela's sketch, the appointment functions become one tool whose `action` parameter selects the operation. Its one-line description grows into a thorough one, its name is namespaced to the scheduling system, and its results carry only the fields that matter.